A developer at a property management firm wants to replace the key that signs tokens for her maintenance-scheduling agents. She listed the new public key in the settings of the self-hosted Claude Managed Agents server, yet the set of keys on her web host looks unchanged.

She picked the right setting. `agent_identity.published_key_files` (`CMA_AGENT_IDENTITY__PUBLISHED_KEY_FILES`) lists the paths of extra PEM public keys for the key set, and it is meant for rotating the signing key.

```yaml
agent_identity:
  published_key_files:
    - /etc/cma/next-key.pub.pem
```

Two limits apply. First, the list gets to the web host only after she gives it to `export-issuer` and publishes the resulting files again, which explains the unchanged key set. Second, a listed key is not used for signing. The server's signing key comes from `key_file`, `key_secret`, or `kms_key`, whichever one is set.